**Q: Our non-JavaScript port of the Claude API skill's eval runner already writes the right files. Surely matching the output format is enough?**

Matching the files is half of it. A custom-language replacement for `runner-scaffold.mjs` should also preserve the scaffold's behavior: the `--variant`, `--model` and `--reps` flags, rep-aware filenames with resume (a rep is one repetition of a case), backoff, a per-case wall-clock ceiling, and a failure sidecar. It needs the harness-integrity gate too. Compute a sha over the runner file plus the files in `_state.json.harness_paths`, and refuse to run on a mismatch until the user re-approves. That approval is the human's to give and never the AI agent's, exactly as with the scaffold's `--approve-harness` flag.